Arrows in a platform engineer's architecture diagram keep running over the boxes, and she needs a clean data shape for both. The code map template in the playground skill of Anthropic's Playground plugin (claude-plugins-official repository) gives each node an id, label, subtitle (the file path), x, y, w, h, layer and color. Each connection has from, to, type and an optional label. The `renderDiagram()` function keeps nodes whose layer is switched on in `state.layers`, then draws connections first so they lie under the nodes.

```javascript
const nodes = [
  { id: 'api-client', label: 'API Client', subtitle: 'src/api/client.ts',
    x: 100, y: 50, w: 140, h: 45, layer: 'client', color: '#dbeafe' },
];

const connections = [
  { from: 'api-client', to: 'server', type: 'data-flow', label: 'HTTP' },
  { from: 'server', to: 'db', type: 'data-flow' },
];

function renderDiagram() {
  const visibleNodes = nodes.filter(n => state.layers[n.layer]);
  connections.forEach(c => drawConnection(c));
  visibleNodes.forEach(n => drawNode(n));
}
```